Claude Cowork is a signed desktop application that Anthropic makes available for macOS and Windows. It runs as a standard user-space application and needs no kernel-level components. Updates arrive through standard auto-update channels. The CIO FAQ in Anthropic's Claude for legal adoption roadmap adds that IT can deploy and manage Cowork using MDM (mobile device management) and standard endpoint management tools.